**`ccr_agent_proxy_profile_updated` in the Activity Feed**

`ccr_agent_proxy_profile_updated` records a change to a Claude Tag Bundle, which event names call a proxy profile. Its `updated_fields` list says which part changed:

| Bundle part | Name in `updated_fields` |
| --- | --- |
| Instructions | `system_prompt_addendum` |
| Repositories | `github_installation_permissions` |
| Plugins | `plugin_ids` |

The text of the instructions isn't in the event. It is recorded while the Compliance API is on, for changes made in claude.ai or with the Claude Tag API, a beta for Claude Enterprise organizations only.